A controller preparing a batch of simple transfers for TRES Finance has nothing to put under the function name or method ID for these rows. To keep the spreadsheet tidy, she considers removing those empty columns before uploading.

She needs to leave them in. The tres-upload-tx-header-validation skill in the TRES Finance plugin for Claude Code states that `Fiat Value` is the only optional column of the bulk transaction upload CSV, and that all other 16 columns are required in the header row even if a given cell is empty. Those 16 are `Year`, `Month`, `Day`, `Time`, `Organizational Wallet`, `Participating Wallet`, `Network`, `Direction`, `Financial Action`, `Asset Identifier`, `Amount`, `Fiat Currency`, `Transaction Hash`, `Transfer ID`, `Function Name` and `Method ID`. For her file, the headings `Function Name` and `Method ID` stay in the first row while the cells below them are blank.